Getting specific answers about a private file, such as an 800-page financial document, depends on placing the relevant content in the prompt, because its contents are unknown to Claude. Only a limited amount of text fits in a Claude API prompt, so delivering the right material from a very long file is a real problem. Retrieval Augmented Generation (RAG), which sends only the most relevant chunks of a document, is the technique that addresses it.